The team behind a recipe app wants its meal-plan generator to finish sooner. An engineer turns down how hard the Claude model works and finds that plans arrive earlier, yet the words stream onto the screen at much the same pace as before. He suspects the change only half applied.

This is the expected behavior of effort on the Claude API. Effort is the setting for how many tokens the model spends on thinking, text and tool calls. A lower level trades some capability for fewer tokens. Since output tokens are written one at a time, fewer of them make each call shorter, while output speed, the rate at which tokens appear, stays about where it was.

The gain comes from having less to write, and it is paid for in capability. He should score the lower level on a set of representative meal-plan requests before shipping it.